A developer at a language-learning company uses Claude Platform to power the company's app. A friend at another firm told her to open Organization settings > API and flip a switch to send Claude activity to a security tool. She wants to know whether those directions apply to her.

They describe the Claude Enterprise procedure for the Claude Compliance API, in which the Primary Owner enables the API and an access key is created. Claude Platform customers can use the Compliance API too, but to set up an integration they contact their Anthropic sales team. Compliance API documentation is on Claude API Docs.

For Claude Platform, the API provides activity feed events: admin and system events such as API key creation, and resource events such as file creation. Conversation content (prompts and model responses) is not available through it for Claude Platform.